A typo in Claude Desktop's mode restriction doesn't leave the device unrestricted, because the app reads a misspelled value as `3p`, the third-party inference mode. Delivering the restriction from a bootstrap server has no effect at all, since Claude Desktop disregards it in the bootstrap response. Both rules concern `deploymentMode`, a key for version 4.16336.0 or later that an administrator has to place in the managed source, for example the MDM profile.